Suppose a marketing tool has to turn trending topics into posted videos. It begins by finding related trending topics on Twitter. Claude then handles three steps in a row: picking the most interesting topic, researching it, and writing a short-format video script. An AI avatar and text-to-speech create the video, and the final step posts it to social media. Running these six ordered steps in place of one massive prompt is an example of a chaining workflow.